**`sandbox_egress_restricted` on Delete Invite**

`sandbox_egress_restricted` is an error code that the Claude API's Delete Invite endpoint can return, and it comes with HTTP status 403. Delete Invite is the beta organization endpoint that deletes a pending invite through `DELETE /v1/organizations/invites/{invite_id}`. This code is not its only possible failure: like any Claude API method, the endpoint can also return the general HTTP errors.